Claude Opus 5.6 and Claude Sonnet 5.6 are served on Amazon Bedrock only through the `bedrock-runtime` endpoint, unless Anthropic's docs later add Mantle for them. The limitations of `bedrock-runtime` therefore determine what the two models support on Bedrock. The endpoint's documentation page lists what it lacks, and a developer should consult it before using a feature with either model. One known limit is that top-level `cache_control`, the automatic prompt caching setting, returns a 400 error there.